**Q: I've seen plenty of quotes with margin blended into labor and burden. I take it the quote-build skill in Claude for Manufacturing folds it in the same way?**

No. The quote-build skill in Anthropic's Claude for Manufacturing plugin applies margin per the plant's configured rules and shows it "as its own line and never buried." The stated reason is that an estimator who is negotiating needs to see exactly how much room they have.

That line has one home. The skill produces two documents, an internal cost-basis sheet that the estimator keeps and a customer-facing quote. The margin line appears on the internal sheet and never in the customer quote.